**Q: I thought Claude in Chrome always asked before doing something in the browser. In VS Code it just went ahead without a prompt. Did I switch something off?**

The cause is likely your permission mode combined with a change in Claude Code 2.1.349 (December 16, 2026). In VS Code, that release changed Claude in Chrome, when it's enabled by default, to follow the session's permission mode. As a result, auto mode and bypass mode no longer asked before browser actions. Check two things: whether Claude in Chrome is enabled by default for you, and which permission mode the session uses. If it is enabled by default and the session is in auto or bypass mode, the missing prompt is expected.